Some weeks ago, Ahmed worked out a shift rotation for his restaurant kitchen in a conversation with Claude. Now he is scrolling through a long list of old chats to find it. He also keeps a note on his phone with the facts he retypes every time: twelve cooks, two locations, closed on Mondays.

Chat search and memory in Claude address both annoyances. Chat search lets a user search past conversations, so Ahmed can search for the rotation discussion and stop scrolling. Memory lets Claude remember key details across sessions, meaning from one separate conversation to the next, which is the job his phone note has been doing.

Memory is also counted among Claude's personalization features, alongside a preferred name and other options that shape Claude's responses.